# Troubleshooting: sign-in and CAPTCHA options missing in Claude's browsers

This entry covers Team and Enterprise organizations that use the built-in browser in Claude Desktop or the Claude in Chrome extension.

## A site shows a CAPTCHA and the user can't select **Let Claude try**

That choice depends on the organization setting **CAPTCHAs and other human checks**, which is off by default on both plans. The user can still complete the check personally while it's off.

1. Check whether the organization has enabled HIPAA. If so, the setting isn't available.
2. Otherwise, have an Owner or Primary Owner open **Organization settings > Capabilities** and turn the setting on. If a list of roles opens, they review the selected ones and click **Turn on**.
3. On an Enterprise plan, check the user's role. A user with a custom role also needs the capability called **CAPTCHAs and other human checks**.

## Claude doesn't offer the secure sign-in form

The secure sign-in form is where Claude asks a user to enter login details. No admin setting controls it directly, so look at these causes:

- **The browser is off.** Claude can't request the form for a browser that the organization has turned off.
- **The platform doesn't match.** A task started on claude.ai or in the Claude app needs Claude Desktop on macOS or Windows for the form.
- **The organization is excluded.** The form isn't available in some organizations, among them those with HIPAA, zero data retention, or customer-managed encryption keys enabled. The same exclusion applies to having Claude find one-time sign-in codes.